**The header name for context editing**

After a planning meeting, the developer of a sailing-club logbook assistant has one action item: switch on the Claude capability that the lead picked out. She searches her notes for a header string containing the word "editing" and finds nothing.

The capability is context editing, a beta feature of the Claude API, and its beta header is worded differently from its name: `context-management-2025-06-27`. A beta header is the string that enables a particular beta feature. In the Anthropic Python SDK it goes in the `betas` list of a call made through the client's `beta` property:

```python
from anthropic import Anthropic

client = Anthropic()

response = client.beta.messages.create(
    model="claude-opus-5-6",
    max_tokens=1024,
    messages=[{"role": "user", "content": "Hello, Claude"}],
    betas=["context-management-2025-06-27"],
)
```

Compared with an ordinary `client.messages.create` call, two things differ: `.beta` appears in the method path, and the `betas` argument is added.